**Why a Claude Tag bundle can have no effect in a channel**

If an admin attaches a Claude Tag bundle to a Slack channel, or to that channel's workspace, and Claude doesn't get the bundle's access there, the way the channel is shared is one thing to check. Channel-level and workspace-level bundles are both left out for one type of channel. That type is the channel shared across workspaces within the organization's Enterprise Grid, which is handled differently from a Slack Connect channel shared with another company.